**Requirements for `--use-anthropic-git-proxy`**

`--use-anthropic-git-proxy` enables the Anthropic git proxy on a Claude Code self-hosted runner (public beta, Team and Enterprise plans) and has three requirements:

- **Claude Code v2.1.267 or later.**
- **`--capacity 1`, the default.** Each runner process handles one session at a time, so run more replicas for parallelism.
- **Git 2.32 or later.** Older git ignores the per-session git configuration that the runner sets up for the proxy.

If the capacity or git requirement is unmet, the runner refuses to start.